After installing the Wingspan plugin for Claude, or after re-authorizing it, a user may want to know that the link to Wingspan works and whose sign-in it uses. The same check is useful at any other time to make sure Claude is reading from the correct Wingspan account. The plugin component that tests the connection and reports the signed-in identity is called connect.